How does a self-hosted Claude Managed Agents server decide that an MCP server's URL falls under a given OAuth authorization server? It compares the URL with configured prefixes by complete path segments, on an identical scheme, host, and port, and leaving the path off a prefix takes in all paths. Those prefixes go in `urls`, one of two mandatory fields in each entry of the file-only list `agent_identity.wag.authorization_servers`, which workload authorization grants use. The other is `issuer`, copied exactly from the issuer URL in that authorization server's metadata.